On Friday, Claude drafted a database migration outline for Jonah and saved it as a temporary file. He restarted his laptop over the weekend, and on Monday the draft was gone.

The file lived in the Claude Code session scratchpad, the per-session directory for Claude's intermediate results, helper scripts and drafts. Scratchpad files last as long as the session's transcript: the retention sweep, which removes session data older than `cleanupPeriodDays` (30 days by default), deletes the scratchpad when it deletes the transcript. The scratchpad also sits under the system temp location, so the operating system can clear it earlier, such as on restart.

The `claude purge` command, which deletes one project's Claude Code state, doesn't touch the temp directory and so leaves scratchpads alone. Next time Jonah wants to keep a draft, he should ask Claude to move it into his project.